**Q: I saved an environment ID from earlier. How do I look up just that one environment through the Claude API?**

Use the Get Environment endpoint, which is part of the beta section of the Claude API reference. It is a `GET` request to `/v1/environments/{environment_id}`, and it retrieves one specific environment by its ID. Put your saved ID in place of `{environment_id}` in the path.

With the example ID `env_011CZkZ9X2dpNyB7HsEFoRfW`, the request line looks like this:

```
GET /v1/environments/env_011CZkZ9X2dpNyB7HsEFoRfW
```

Anthropic's example calls to this beta endpoint send the header `anthropic-beta: managed-agents-2026-04-01`. A successful call returns a `BetaEnvironment` object that describes that single environment.